Printing each item of a basic stream in the Claude Python SDK shows event objects, not plain strings of text. The loop below assumes an existing SDK `client`, a `model` name and a `messages` list.

```python
stream = client.messages.create(
    model=model,
    max_tokens=1000,
    messages=messages,
    stream=True
)

for event in stream:
    print(event)
```

The output opens with an object for the start of the message, followed by one for the start of a content block. Their class names are `RawMessageStartEvent` and `RawContentBlockStartEvent`, in that order.